A math tutoring app handles both quick arithmetic checks and multi-step proofs. Its developer appends phrases like "think hard" or "answer quickly" to prompts and would prefer real controls over how much reasoning Claude does. The app uses Claude Models on Google Cloud (Anthropic managed), Anthropic's Claude API accessed through a Google Cloud project.

The thinking and effort features apply, and both are supported on this offering. Thinking is available in adaptive, extended, interleaved and preserved forms, and turning thinking off is supported too. Effort is available without a beta label.

Four related features are beta here: progress updates for thinking, thinking titles, per-message effort and task budgets. A tutor that mixes easy and hard questions in one conversation would look at per-message effort, keeping its beta status in mind. Model support for each is given in the feature page's **Availability** section.